**One request, many records**

A data engineer at a publisher asks Claude in Word to tidy a table, then finds several linked entries in the telemetry store instead of one. She needs to know how they fit together and which fields hold what the user typed or worked on.

Office agents send traces to a custom OpenTelemetry collector, which is available to Claude Enterprise organizations and direct provider deployments (Amazon Bedrock, Google Vertex AI or a gateway). Each user turn produces a parent/child tree of up to five span types, a span being one recorded operation. The types are `agent.query` (the root), `agent.stream`, `agent.tool_execution`, `agent.compaction` and `file.upload`, and the last requires a Claude account sign-in.

Attributes marked [content] in the span schema carry user-generated data and form the audit payload. Examples are `user.message`, `document.url`, `tool.input` and `tool.output`. Nothing is redacted or filtered, but assistant response text is not emitted.